Which server errors go away on their own? A developer at a car rental company asks this while drafting an on-call guide for a connector that reads Anthropic's Compliance API.

Responses with status 502, 503, 504 and 529 are generally transient. They get the same treatment as a transient 500: exponential backoff that starts at 1 second and doubles up to 60 seconds. The guide needs four exceptions, and all of them are 503s:

- A small set of 503s from the local session endpoints (sessions run on users' machines), which depend on an organization's settings or encryption key rather than on load.
- A 503 with `error.details.error_code` of `deletion_not_run` that carries `x-should-retry: false`.
- A 503 with the code `organization_data_location_unknown`.
- A Security posture 503, which can keep recurring for one organization.